**I tucked `skills/`, `commands/`, and `.mcp.json` inside `.claude-plugin/` to keep my Claude plugin tidy. That's where plugin stuff lives, right?**

No. In a Claude plugin, `.claude-plugin/` holds one thing, the manifest `plugin.json`. Move everything else up to the plugin's top level:

```
expense-reports/
  .claude-plugin/
    plugin.json
  skills/
  commands/
  .mcp.json
```

So the skill folders, the command files, and the `.mcp.json` file that references your remote MCP server are all siblings of `.claude-plugin/`, not children of it. Leave the manifest where it is when you rearrange things. Anthropic's directory accepts a plugin only when the manifest is at `.claude-plugin/plugin.json`.